**Question:** I want a hard ceiling on how much fetched content lands in the context, PDFs included. Is `max_content_tokens` on the Claude Messages API web fetch tool a strict limit?

**Answer:** It is not strict, and it doesn't cover PDFs. On the `web_fetch_20250910` tool, `max_content_tokens` sets the maximum number of tokens used by including web page text content in the context. Two caveats matter for your plan: the limit is approximate, and it does not apply to binary content such as PDFs. The field is optional, takes a number or null, and has a minimum of 1. This entry in the `tools` array of `POST /v1/messages` holds web page text to about 5,000 tokens:

```json
{
  "type": "web_fetch_20250910",
  "name": "web_fetch",
  "max_content_tokens": 5000
}
```